The "expert tip" box in a wine-pairing app has been blank ever since its developer changed the model that coaches the main one to `claude-opus-5-5`.

The app uses the Claude API advisor tool (beta), where the coaching model is called the advisor, and it reads `.text` from the result without checking anything. Claude Opus 5.5 returns encrypted advice: the `content` of its `advisor_tool_result` block is an `advisor_redacted_result`, and the payload sits in `encrypted_content`. A developer cannot read that field and can only replay it, by appending the full `response.content` to `messages` on the next turn.

Encrypted output also comes from Claude Opus 5.6, Opus 5, Fable 5.2, Mythos 5.2, Fable 5.1, Mythos 5.1, Fable 5, Mythos 5, Sonnet 5.6, Sonnet 5.5 and Haiku 5.5. The app should check the `content` type first and hide the box when it is `advisor_redacted_result`.